**Someone told me that Solve Intelligence can run an invalidity search overnight while the team is off. Is that accurate, and what does Claude do during the run?**

That is accurate. Invalidity work requires a team to show that a patent's claims aren't new, and teams using Solve Intelligence schedule those runs off-hours or overnight. During a run, Claude interprets the claims, generates search strategies, reviews candidate references, traces citation networks and tests each document against individual claim limitations. Angel Wang, Partnerships Lead at Solve Intelligence, described the work as compressed "into hours when you don't even need to be awake." The attorney comes back to cited analysis and spends the day deciding what holds up and what to tell the client.